Server-to-Server OAuth is the Zoom authentication method that the Zoom plugin's Authentication Guide recommends for backend use. It fits services that call Zoom APIs without needing any user interaction. The guide, which ships in the partner-built Zoom plugin in Anthropic's knowledge-work-plugins repository, sets it apart from User OAuth 2.0, the method meant for applications that act on behalf of individual users.